Hard-coding a model's limits into a configuration file means that someone has to look them up and type them in. A router that sends work to Claude Haiku 5.5 can instead ask for that information in code, since the model's limits and capabilities can be queried programmatically. The part of Claude Platform that answers such queries is the Models API, and the model's ID on the Claude API is `claude-haiku-5-5`.